Checking tide tables is harmless, and the ferry company building a scheduling agent wants those lookups to go straight through with nobody clicking a button. The developer needs to know what her code does when such a request arrives already cleared.

In Claude Managed Agents, a request for one of her functions is an `agent.custom_tool_use` event. When its `evaluated_permission` is `"allow"`, her client runs the tool with `event.name` and `event.input`, then sends a `user.custom_tool_result` whose `custom_tool_use_id` is `event.id` and whose content is the output as a text block. Below, in the TypeScript SDK, `callTool(name, input)` is a function she writes:

```typescript
if (event.type === "agent.custom_tool_use" && event.evaluated_permission === "allow") {
  await client.beta.sessions.events.send(session.id, {
    events: [
      {
        type: "user.custom_tool_result",
        custom_tool_use_id: event.id,
        content: [{ type: "text", text: await callTool(event.name, event.input) }],
      },
    ],
  });
}
```